**Q: A colleague told me Spring.new claims time savings above 90% from using Claude. Is that right?**

Yes. Anthropic's customer story reports that Spring.new achieves 95-99% time savings on R&D projects with Claude. Spring.new is a platform for building custom business applications from natural language prompts, and it runs Claude on Google Cloud's Vertex AI. The figure appears among the story's key results and applies specifically to R&D projects. Another key result listed there is that Spring.new enables business users to build production-ready tools independently, instead of relying entirely on a development team.